**The Zoom RTMS webhook handler: send 200 first**

A Zoom RTMS webhook handler is the endpoint that receives RTMS events from Zoom. The troubleshooting guide in the Zoom Plugin for Claude says it should respond 200 immediately, before any processing, and do the real work asynchronously afterward. In Express-style JavaScript, `res.status(200).send()` comes first and `setImmediate` defers the event handling. Awaiting heavy processing before the 200 is wrong, because Zoom retries while it waits.

```javascript
app.post('/webhook', (req, res) => {
  res.status(200).send();  // FIRST!
  
  // Then process asynchronously
  setImmediate(() => {
    handleRTMSEvent(req.body);
  });
});
```